**Our newsletter went out and I'm not a numbers person. Can the Email Marketing for GoHighLevel plugin just tell me how it did?**

That is the purpose of the check-email-results skill in MakeBox's Email Marketing for GoHighLevel plugin for Claude. It reads the results of an email campaign in plain words, covering opens, clicks, unsubscribes, spam reports and bounces, and it also says what to do next. Its description names the kind of question it is meant for, such as "how did our newsletter do" or how many people opened it.